**How do I switch to the new self-hosted Claude Managed Agents release on Docker Compose?**

*First upgrade for me. The backup is finished and the new archive is extracted. How do I move from the old stack to the new one?*

It takes two commands. In both, `<new-directory>` stands for the full path of the `compose` directory inside the new archive.

Begin in the old Compose directory. This confirms that the new `.env` file exists and then stops the old stack:

```bash
ls "<new-directory>/.env" && docker compose down
```

Next, build and launch the new stack:

```bash
cd "<new-directory>" && docker compose up --build -d
```

The second command waits until your server is healthy. During startup, the new release migrates the database and then starts the server. Never append `-v` to `docker compose down`, because that option deletes the database.